**forms.md in the `pdf` skill**

forms.md is the file that the `pdf` skill of the research-agent demo, in the anthropics/claude-agent-sdk-demos repository, points to for PDF forms. The skill tells Claude to follow the instructions in forms.md whenever a PDF form needs to be filled out. Its quick reference table names pdf-lib or pypdf as the best tools for that task and, in place of a command or code snippet, says "See forms.md".